A tutoring app bills each school's Claude usage to that school. One evening its back end asks for a school's new tokens, the connection drops, and the answer never arrives. The developer fears that the school is now locked out.

Linked billing in Claude Platform OAuth (beta) allows for this case. Each refresh at `auth.claude.com` replaces the refresh token that was sent, which is the credential that obtains new access tokens for a linked customer. If the replaced token arrives again for the first time within 30 seconds, the server returns a new pair of tokens and revokes the pair that never arrived. The exception is a token that was under 30 seconds old when it was replaced, which gets `invalid_grant`.

The tutoring back end should therefore send the same refresh token once more, right away. If new tokens come back, it stores them and uses only those.